Every night, a subtitling service starts an agent that runs timing checks on caption files and fixes what it finds. The developer never added a spending guard, because a stuck job used to halt by itself after a few hundred rounds.

That stopping point is gone in self-hosted Claude Managed Agents 0.20.0. The release let a turn that calls sandbox tools or custom tools continue past 500 model replies, so such a turn can run without a limit. An agent that keeps retrying one broken caption file would go on making model requests while everyone sleeps.

Give every unattended session a session budget. Its amount is written in cents: "500" means $5, so a $20 allowance for a night's captions is "2000". Entering "20" would give the session 20 cents.